**Q: Excel started warning me about a circular reference as soon as I linked interest expense. What does the 3-statement-model skill say to do about that?**

Interest expense creates a loop in a three-statement model: Interest → Net Income → Cash → Debt Balance → Interest. The 3-statement-model skill in Anthropic's financial-services repository handles the loop with two measures. The first is to turn on iterative calculation in Excel, found under File → Options → Formulas → Enable iterative calculation, with maximum iterations set to 100 and maximum change set to 0.001. The second is to add a circuit breaker toggle, which the skill places in the Assumptions tab.